A ticketing company calls Claude from several services: a TypeScript chat front end, a Go routing worker and a C# billing job. An engineer wants every service to cap the conversation text attached to its traces, and she finds that the option name copied from one codebase doesn't match the others.

The Anthropic SDK's OpenTelemetry tracing has one setting for this, the span content limit. It bounds how much content a span, a step in a trace, holds in Full content mode, and defaults to 0.75 MB. Its base name is `traces.max_content_bytes`, and these languages spell it differently:

* TypeScript, Java and PHP: `traces.maxContentBytes`
* C#: `Traces.MaxContentBytes`
* Go: `option.WithOpenTelemetryTracesMaxContentBytes()`

Her chat front end uses the first form, the billing job the second, and the routing worker the third. She lowers the value if a platform or proxy rejects large requests.